**Change request template: register the Claude Console app with Google Workspace**

**Purpose:** Let people open the Claude Console for Claude Models on Google Cloud (Anthropic managed), which Google handles as a third-party app.

**Implementer:** An administrator who has the **Service Settings** privilege in the Google Admin console.

**Client ID to search for:** `713353885684-ipfv4m15r2hpjl35kb76napu1lghk3mc.apps.googleusercontent.com`

**Field 1, Scope (who is covered). Choose one:**

- The people who hold `roles/claude.admin`. List their organizational units, which the implementer picks through **Select org units** and **Include organizations**.
- Everyone. The implementer leaves the top organizational unit selected.

**Field 2, Access to Google data. Choose one:**

| Option | What the app can reach | When to pick it |
| --- | --- | --- |
| **Specific Google data** | Only the scopes specified | Specify all of `openid`, `email` (also written `https://www.googleapis.com/auth/userinfo.email`) and `https://www.googleapis.com/auth/claude.api` |
| **Limited** | Unrestricted Google services only | The organization restricts no Google services |
| **Trusted** | All Google services, restricted and unrestricted | Only when neither other option can be used |

A request for **Trusted** should say why the other two are ruled out. The Claude Console requests only the three scopes in the table, but **Trusted** doesn't limit the app to them.

**Procedure:**

1. Open **Security > Access and data control > API controls** and click **Manage App Access**.
2. Click **Configure new app** under **Configured apps**.
3. Enter the client ID, click **Search** and click the app in the results.
4. Apply field 1 and click **Continue**, then do the same for field 2.
5. Review the settings and click **Finish**.

**Verification:** Allow up to 24 hours, since changes can take that long to apply.